Claude for Small Business, Anthropic's set of connectors and workflows for small business owners, keeps a business's existing software permissions in force. If an employee can't see something in Intuit QuickBooks or Google Drive, that employee can't see it through Claude either. Anthropic also states that by default it doesn't train on business data on Team and Enterprise plans. Full details of these controls are in Anthropic's Trust Center.